**A wildcard host entry does not cover the bare domain**

A request to `example.com` is not matched by the entry `*.example.com`; only subdomains of `example.com` are. Entries without a wildcard are compared against the request host exactly. These rules determine which outbound requests receive a vault credential's secret, and the Anthropic Terraform provider (public beta) documents them for the `anthropic_beta_vault_credentials` data source under `networking.limited.allowed_hosts`.

```text
items.auth.environment_variable.networking.limited.allowed_hosts
```